**An admin key should be able to read chats through the Compliance API, right?**

*I'm an organization admin in the Claude Console, so I assumed my `sk-ant-admin01-` key opens every compliance endpoint.*

It doesn't. A Console Admin API key can hold Compliance API scopes only for the Activity Feed and for Safety Cases and Safety Notices. When it calls an endpoint that needs any other scope, the endpoint returns 403 Forbidden. Reading chats requires `read:compliance_user_data`, so that request falls in this group.

Chats, files, projects, and users are reached with a Compliance Access Key (`sk-ant-api01-...`) carrying the matching scope. Primary owners and organization owners create those in claude.ai, and they are available only to organizations that are part of a Claude Enterprise tenant.